The `user_setting` scopes are the granular OAuth scopes for a Zoom Phone user's profile settings. `phone:read:user_setting` is listed for the "Get a user's profile settings" endpoint and `phone:update:user_setting` for "Update a user's profile settings". The Zoom plugin's `granular-scopes.md` in Anthropic's knowledge-work-plugins repository shows each of them unsuffixed and also with `:admin` or `:master`, for example `phone:read:user_setting:admin` and `phone:update:user_setting:master`.